**Q: How do I get `mcpdo`? And where's the full command list?**

`mcpdo` is the experimental MCP command-line client bundled as a second bin in the `@modelcontextprotocol/inspector` npm package, so you install that package. A global install puts the command on your machine, and `npx -p` runs it with no install:

```bash
npm install -g @modelcontextprotocol/inspector
mcpdo --help

# or without installing
npx -p @modelcontextprotocol/inspector mcpdo --help
```

For the full, authoritative list of commands and flags, run `mcpdo help`, or `mcpdo <command> --help` for a particular command.